**The Helium 10 plugin for Claude covers inventory too, doesn't it? I thought I saw something about FBA.**

You saw correctly. Two inventory tools appear in the tool list of the Helium 10 plugin on the Claude marketplace. The first is `get_fba_inventory_health_status`, whose name refers to FBA inventory health, and the second is `get_inventory_values`. They sit alongside the plugin's tools for keywords, ads, profit and loss, listings and competitors. The marketplace listing supplies the two names without spelling out their parameters or output fields. As with the rest of the plugin, they require an active Helium 10 Diamond plan, and accounts on lower tiers are not supported.